**A while back we switched on Bedrock data retention so that one team could use Claude Fable. Another team now wants Claude Opus 5.6. Is their traffic covered by that same switch, or is it a Fable-only thing?**

It isn't limited to Claude Fable. When your AWS account already has Amazon Bedrock data retention turned on, prompts and responses for Claude Opus 5.6 are retained too. This describes accounts that Anthropic or AWS hasn't confirmed for zero data retention with Claude Opus 5.6.

The scope of the setting is the AWS account, region by region: it applies across your account in each region where you set it. A project can also have its own setting, so check both the account setting for the region the second team uses and any setting on its project.